Most weeks, an independent market researcher exhausts his Claude Pro allowance before his reports are done. His workaround has been to save up questions in a notes file until the limit resets, which delays client work.

He has two ways to get more. One is to change plans: Max and Ultra are individual plans that offer more usage than the Claude Pro plan. The other is to stay on Pro and enable usage credits, a feature that lets Pro subscribers continue working with Claude beyond the plan's included usage limits. Since he runs short nearly every week, a plan with more usage is worth comparing. A colleague who overruns only during an occasional deadline could keep Pro and turn on usage credits instead.